# Questions and Answers: Adding to a Design System

These answers concern `/design-system extend [pattern]`, the mode for designing a new component or pattern in the design-system skill of the Design plugin, found in Anthropic's knowledge-work-plugins repository.

**What counts as a pattern?**
A pattern is a common UI solution that combines components, which are reusable UI elements. The skill's four kinds are forms (input groups, validation, submission), navigation (sidebar, tabs, breadcrumbs), data display (tables, cards, lists) and feedback (toasts, modals, inline messages).

**Where does a proposal start?**
The extend template opens with the problem, meaning the user need or gap that the new component addresses. Next comes a table of existing related components, showing what each shares with the proposal and why it is not enough. For a new feedback element, for example, that table could weigh a team's existing toast and modal.

**What does the proposed design contain?**
It covers the API or props, the variants, the states and the tokens used for color, spacing and typography. Tokens are the atomic values that define the visual language. An accessibility part follows the design.

**What happens to unresolved matters?**
They go under Open Questions at the end, which lists decisions needing design review and edge cases to resolve.

**Which principles does the skill set for the system as a whole?**
There are four. Consistency comes before creativity, as the system exists so teams don't reinvent the wheel. Flexibility within constraints means components should be composable rather than rigid. Everything should be documented, since "if it's not documented, it doesn't exist." Finally, teams should version and migrate, because breaking changes need migration paths.